**Why the test page comes before review: a textbook passage on connector sign-up**

A change that reaches all of your users at once deserves a rehearsal, and sign-up from your connector is that kind of change. With this feature, people who add your connector in Claude see a dialog box offering **Continue with Claude**. A listing starts with the dialog box off, and it remains off until you ask Anthropic to enable it. Throughout testing and review, "the app" means the OAuth app behind your live server. Your test app plays no part at this stage.

Once Anthropic turns the dialog box on, you can't restrict it to a group of testers. Reversing the change also takes time: you contact Anthropic support, and switching it off takes about 2 hours. The rehearsal space is the connector's test page on claude.ai, which brings up the dialog box every time someone clicks **Connect** or **Test again**. Using the test page never starts a review.

Review is a separate request that you make afterward, and Anthropic completes it before enabling the dialog box. You usually request it when three conditions hold: the app's status is **Active**, **Who can link** reads **Any Claude user**, and the app has no other review open. A connector request that you submitted earlier counts as an open review. An app still in **Testing** has to be published for review first, and an app limited to your organization has to be opened to other people.

Signing in with Claude is a Beta Service, meaning prerelease software supplied under your agreement with Anthropic, such as the Commercial Terms of Service, and the Service Specific Terms. Its endpoints, parameters and behavior can change during the beta, and it might not be suitable for production use.